**Standard layout: default files of a Claude Code plugin**

The standard layout assigns every component type of a Claude Code plugin a default location under the plugin root. Claude Code uses it when the manifest doesn't point somewhere else. The single-file locations are:

| Path | Holds |
| :- | :- |
| `.claude-plugin/plugin.json` | The manifest, with metadata and configuration (optional) |
| `hooks/hooks.json` | Hook configuration |
| `.mcp.json` | MCP server definitions |
| `.lsp.json` | LSP server configurations |
| `monitors/monitors.json` | The monitors array |